Oleksandr's team reaches Claude through their AWS account. He copied a colleague's file retrieval command that points at api.anthropic.com with a bearer key, but his team has AWS credentials rather than that key.

On Claude Platform on AWS, the Download File endpoint of the beta Files API is reached at a regional host, and the request is signed with AWS SigV4, using the access key pair. It also carries a session token header and a workspace ID header:

```bash
curl https://aws-external-anthropic.$AWS_REGION.api.aws/v1/files/$FILE_ID/content \
    -H 'anthropic-version: 2026-10-21' \
    --aws-sigv4 "aws:amz:$AWS_REGION:aws-external-anthropic" \
    --user "$AWS_ACCESS_KEY_ID:$AWS_SECRET_ACCESS_KEY" \
    -H "x-amz-security-token: $AWS_SESSION_TOKEN" \
    -H "anthropic-workspace-id: $ANTHROPIC_AWS_WORKSPACE_ID"
```

The region appears twice, once in the hostname and once in the signing string, and both come from `$AWS_REGION`. Oleksandr sets `$FILE_ID` to the ID of the file he wants.